**Q: Given how much Anthropic's Founder's Playbook stresses validation, I assume the safe move is to keep researching until I'm certain the idea works. Is that the advice?**

No. Anthropic's Founder's Playbook for AI-native startups says you will never have certainty at the Idea stage, its research phase before building, and that waiting for certainty "is its own failure mode." The bar it sets is lower and reachable: enough qualitative evidence that committing to an MVP (minimum viable product) is a reasoned decision instead of an act of faith. The guide words this check as "Do you have enough signal to justify building?", one of its three criteria for leaving the stage.